A bakery owner finds a tax estimate in her files and cannot tell which period it covers or whether the rates behind it are current. Summaries produced with the tax-season-organizer skill, from Anthropic's Small Business plugin, answer both questions at the top of the page.

The skill specifies that the quarterly estimated tax summary starts with an H2, a second-level heading, reading "Estimated tax summary" along with the quarter and the tax year. Beneath it, a subline gives three things: the prepared date, the year the rate tables came from, and the words "For review by your accountant." She can compare the tax year in the heading with the rate-table year in the subline to see whether they match. The skill also places the not-tax-advice line in this header itself, not just in chat.